Participants receive findings from later research on their samples only when those findings are clinically actionable and institutional review board (IRB) approval exists; otherwise nothing is returned. Nor do they gain financially if the blood, tissue or other material is used commercially. The samples, held in coded or deidentified form, may go to academic or commercial researchers for studies not yet defined, with genetic/genomic research and biomarker discovery as possibilities. These statements make up the Future Research Uses content that Anthropic's clinical-trial-protocol skill calls for in Section 10.4.